# Comparing the Three MCP Server Groups in the Bio-Research `start` Skill

The second step of the `start` skill, part of the bio-research plugin in Anthropic's anthropics/knowledge-work-plugins repository, is a connection check. Claude is instructed to list the available tools to find out which MCP servers (the plugin's data source and tool integrations) are connected, arrange the results into three groups, and tell the researcher which servers are connected and which are not yet set up.

Most entries are written as placeholders that begin with `~~` instead of product names. A user who meets an unfamiliar placeholder, or who needs to check which tools are connected, is directed to CONNECTORS.md.

| Group | Entry | Purpose |
|---|---|---|
| Literature & Data Sources | `~~literature database` | biomedical literature search |
| Literature & Data Sources | `~~literature database` | preprint access (biology and medicine) |
| Literature & Data Sources | `~~journal access` | academic publications |
| Literature & Data Sources | `~~data repository` | collaborative research data (Sage Bionetworks) |
| Drug Discovery & Clinical | `~~chemical database` | bioactive compound database |
| Drug Discovery & Clinical | `~~drug target database` | drug target discovery platform |
| Drug Discovery & Clinical | ClinicalTrials.gov | clinical trial registry |
| Drug Discovery & Clinical | `~~clinical data platform` | clinical trial site ranking and platform help |
| Visualization & AI | `~~scientific illustration` | creating scientific figures and diagrams |
| Visualization & AI | `~~AI research platform` | AI for biology (histopathology, drug discovery) |

The first two groups hold four entries each, while "Visualization & AI" holds two. The placeholder `~~literature database` appears twice, once for literature search and once for preprints. ClinicalTrials.gov is the only entry in the three groups listed by its own name.